A backend engineer reading her server logs wants to know which parts of an incoming request from Zoom she can use to check where it came from. According to the Team Chat webhook guide in the Zoom plugin, a partner-built Claude plugin, every Zoom Team Chat webhook (the POST request Zoom sends to a chatbot's server) includes three headers:

```javascript
{
  'x-zm-signature': 'v0=abc123...',          // Signature for verification
  'x-zm-request-timestamp': '1234567890',    // Unix timestamp
  'content-type': 'application/json'
}
```

`x-zm-signature` carries the signature used for verification, in the form `v0=...`. `x-zm-request-timestamp` is a Unix timestamp. `content-type` is `application/json`, because the body is JSON. The first two are the ones she needs: verification builds a message from the timestamp and the body, then compares the computed result with the signature header.